**Decision guide: does the GetYourGuide plugin match a trip?**

The Claude marketplace on claude.com lists a GetYourGuide plugin under the tagline "Book Tours & Activities". A traveler deciding whether to add it to Claude can compare the trip with what GetYourGuide claims in that listing. Four questions cover the main points.

1. **What kind of help is needed?** The listing describes help with building an itinerary, finding inspiration and organizing everything in one place. A traveler who wants any of these three things is asking for what the plugin says it offers.

2. **How soon is the trip?** Timing does not rule the plugin out in either direction. GetYourGuide addresses people who are "booking ahead" as well as people "looking for last-minute ideas".

3. **Where is the destination?** Paris, Dubai, New York and Berlin are the four cities that the listing names for its expert-guided tours. They are examples and not the full set, because the list of cities ends with the words "and beyond".

4. **Do access and booking terms matter?** GetYourGuide advertises its expert-guided tours as coming with "insider access and flexible booking options". Those phrases are the company's own description.

When the answers fit the trip, the next step is the "Add to Claude" link on the GetYourGuide page of the marketplace, which opens in a new tab.